A climbing-gym membership app's developer told a customer that every review file Anthropic saves in the customer's Amazon S3 bucket must land on a fresh name. The customer read the policy and found that only half of the write rules say so.

The customer is right. The review role in the Enterprise Frontier Safeguards (EFS) Terraform setup file on Claude Platform has two write statements. `ReviewCreatesSummariesAndNotices`, for `review-summaries/*` and `review-notices/*`, requires `If-None-Match`:

```hcl
Null = { "s3:if-none-match" = "false" }
```

`ReviewWritesCasesNamingTheKey`, for `review-cases/*`, has no such condition. The two share their other requirements: SSE-KMS (`aws:kms`) with the bucket key's ARN, and a source identity other than `anthropic-efs-review-removal`. The corrected message should limit the fresh-name rule to summaries and notices. The published file serves for review only; the customer runs the file from the **Connect storage** dialog box.